Tomás has an idea for a new Model Context Protocol message and worries that he must build a full test for it before anyone will even say yes.

He does not have to. SEP-2484 (Process, created 2026-03-27, Final) places the conformance test requirement at the move from `Accepted` to `Final`, for Standards Track proposals (SEPs) that change observable protocol behavior. A conformance test expresses a proposal's normative requirements as executable assertions. Requiring one for `Accepted` would mean writing tests before Core Maintainers have agreed that the feature belongs in the specification, and the effort would be lost on every rejected SEP. At `Final`, the hard requirement sits beside the existing reference implementation requirement: consensus has been reached and only implementation work remains. Tomás can seek acceptance first, and the conformance scenario must be merged before his SEP is marked `Final`.